When a teammate tags Claude in a Slack channel and the shared work reaches into one of the team's tools, the account doing that work belongs to Claude, not to the teammate. This is how Claude Tag, offered on Team and Enterprise plans, handles identity: it acts as itself. Admins should not expect to be asked for these tools while stepping through setup, because granting access to them is a task that comes after Claude Tag has launched.